CS8803 is the C# compile error stating that top-level statements must precede type declarations. It shows up in a `Program.cs` that calls the Claude API through the Anthropic C# SDK when a `record`, `class` or `struct` is defined above executable code. This ordering triggers it:

```csharp
using Anthropic;

record City(string Name);              // declared too early

var client = new AnthropicClient();    // CS8803
```

The fix is to move every such definition below the last top-level statement, at the end of the file.